The lead-finder skill's Ideal Customer Profile method, in Anthropic's Small Business plugin, works with two groups of customers after ranking them by value (total revenue times tenure in years, discounted for slow payment). It takes the top quartile, the top 25%, and compares it with the bottom quartile, the bottom 25%. Customers in between are ignored, because the skill's guide states, "The middle tells you nothing."